Jonas operates two agents: one labels incoming bug reports, and the other untangles difficult concurrency problems. He has been adding phrases like "think really hard" to the second agent's prompts and would prefer a proper setting.

The Claude Agent SDK offers the effort level, which is how much work Claude puts into responses. He sets it with the `effort` option, named the same on TypeScript's `Options` and Python's `ClaudeAgentOptions`, and can give each agent its own value.

To adjust it at runtime in TypeScript, in a session started with streaming input, he can call `applyFlagSettings()` on the object that `query()` returns:

```typescript
await session.applyFlagSettings({ effortLevel: "high" });
```

That method takes settings file keys rather than options fields, which is why the key is `effortLevel` there and `effort` in the options object.